A grant writer at a conservation nonprofit keeps drafting in a separate document because she doesn't know who can read what she types into the organization's Claude account. The answer is the same by default on the Team and Enterprise plans. Under Anthropic's commercial terms, conversations and files are not used to train AI models by default, and colleagues can't see them unless they are shared.

There are exceptions she should know about. The Primary Owner, the single top role on the account, can export all conversations, and on Enterprise the organization's compliance tools can reach them through the Compliance API. Anthropic may also process them for internal processes such as safety-related review, product support or incident response, as its Data Processing Addendum describes. If the organization's own agreement with Anthropic differs from this summary, the agreement governs.